`.claude` is the directory where Claude Code configuration lives, such as instructions, settings, skills, and subagents. Its reach depends on where it sits. A `.claude/` directory inside a project applies only to that project, and if you use git you commit most of its files to share them. A `.claude` directory in your home directory, written `~/.claude`, applies to all your projects on that machine. On Windows the home-directory path is `%USERPROFILE%\.claude`.